**Q: Looping over the history twice looks wasteful. Why does Anthropic's Python example for Claude Managed Agents async tools do it, and can I delete the first loop?**

Keep it. The first loop handles nothing; it only records which calls already have a result, adding their IDs to a set named `closed`:

```python
history = [e for e in client.beta.sessions.events.list(session.id) if e.processed_at]
for event in history:
    note_result(event)  # adds a result event's call ID to closed
if any(handle(event) for event in itertools.chain(history, stream)):
    return
```

The per-event handler `handle` acts on a tool-use event only when `event.id not in closed`. Because the set is filled from the entire history beforehand, an old tool-use event whose call was already answered is skipped: no approval prompt and no second run. The example repeats this pre-pass on every connection, reconnects included.